An engineer auditing a C# codebase for an insurance-training simulator has to list every Claude call that returns its result in pieces, because those calls need different handling in the user interface. Opening each method's definition one at a time is slow.

A naming rule in the Anthropic C# SDK makes a text search enough. Every streaming method ends in the suffix `Streaming`, as `client.Messages.CreateStreaming` does next to the non-streaming `client.Messages.Create`. The suffix appears even on a streaming method that has no non-streaming counterpart, so she shouldn't assume that removing it always yields a valid method name.

The methods she finds return streams of chunks, which are parts of the response that can be processed individually on arrival. Those streams generally correspond to SSE (server-sent events) or JSONL responses, and in C# they surface as `IAsyncEnumerable`.